# Review questions: Claude Code skill and workflow settings

**An administrator sets `disableSkillShellExecution` to `true` in managed settings. A developer writes `false` in `.claude/settings.local.json`. Which value applies?**
The managed `true` does. The key, which blocks inline shell commands in skills and custom commands (bundled skills and skills deployed through managed settings excepted), may appear in any settings file, but `false` elsewhere cannot override a managed `true`.

**How do `"user-invocable-only"` and `"off"` differ in `skillOverrides`?**
Both keep a skill out of Claude's sight. The first leaves `/name` available to type, and the second drops `/name` from autocomplete. The remaining two values keep the skill visible to Claude: `"on"` shows it and lets you type `/name`, and `"name-only"` shows the name minus the description.

**Does `"syncClaudeAiSkills": true` enable anything extra?**
No, `true` and unset mean the same thing: terminal sessions signed in with a claude.ai account sync the skills enabled for that account. Only `false` changes behavior. It halts the download, and skills downloaded earlier can be moved by Claude Code to a `.trash/` folder.

**Two colleagues never set `workflowSizeGuideline`, the target agent count for dynamic workflows. Can their defaults differ?**
They can. A person signed in on a Pro plan with Claude Code v2.1.271 or later defaults to `"small"`, while the default otherwise is `"medium"`.

**Which line helps bound what a dynamic workflow spends?**

```json
{
  "workflowSizeGuideline": "small"
}
```

Claude then aims for fewer than 5 agents, but Claude Code sends the value as advice and enforces no cap.